Update Bundle Plugins, part of Anthropic's beta organization API for Claude Tag, replaces the Plugins that a Bundle holds. The request is a POST to the same path used for reading a Bundle's Plugins:

```
POST /v1/organizations/claude_tag/bundles/{bundle_id}/plugins
```

Not every Bundle can be changed this way. Some Bundles are managed in claude.ai, and trying to update one of them returns 400.